A consultancy ships the same invoice-matching agent to clients on different clouds. Its config file has an empty lookup table, with a row for every combination of model and platform, that a developer has been asked to fill in.

Most of those rows collapse into one. The Claude API IDs for the latest models are:

```
claude-fable-5-2    (Claude Fable 5.2)
claude-opus-5-6     (Claude Opus 5.6)
claude-sonnet-5-6   (Claude Sonnet 5.6)
claude-haiku-5-5    (Claude Haiku 5.5)
```

Identical strings identify these models on Claude Platform on AWS, on Microsoft Foundry, and on Claude Models on Google Cloud in both its Google managed and Anthropic managed forms. On Foundry, the request carries the deployment name, which defaults to that ID. Amazon Bedrock is the platform that needs its own row, with IDs such as `global.anthropic.claude-opus-5-6`.